To let agents on a self-hosted Claude Managed Agents server write to a whole family of branches while keeping `main` off limits, end a `git.allowed_push_refs` entry with a slash. The value `refs/heads/agent/` covers `agent/fix-tests` and every other branch under `agent/`. If agents should only read repositories and never push, the settings file lists the host and has no `allowed_push_refs` key:

```yaml
git:
  allowed_hostnames:
    - github.com
```